Imani Taylor's organization uses Claude through Microsoft Foundry. She copied a skill-deletion command written for `api.anthropic.com`, pasted her Foundry key after `Authorization: Bearer`, and then realized that both the address and the header were written for a different platform.

Microsoft Foundry has its own form of the Delete Skill request from the beta API reference. The hostname starts with her Foundry resource name, the path gains an `/anthropic` prefix, and the key is sent in a header called `api-key`:

```bash
curl https://$ANTHROPIC_FOUNDRY_RESOURCE.services.ai.azure.com/anthropic/v1/skills/$SKILL_ID \
    -X DELETE \
    -H 'anthropic-version: 2026-10-21' \
    -H "api-key: $ANTHROPIC_FOUNDRY_API_KEY"
```

Imani sets `ANTHROPIC_FOUNDRY_RESOURCE` to her resource, `ANTHROPIC_FOUNDRY_API_KEY` to her Foundry key and `SKILL_ID` to the skill's unique identifier, then runs the command.